# Decision guide: promotion or base-rate change in the ACME Travel portal

A supplier using the merchant portal of the ACME Travel demo, in Anthropic's anthropics/commerce-agents repository, can lower a price in two ways. Both come from `MockTravelMerchant` in `api/mock_merchant.py`, the example's `MerchantBackend`. It covers the stays in the occupancy fixture, sits over the same `MockTravel` backend the storefront uses, and has analysis turned off.

**If the change should cover only certain dates,** the operation is `stage_promotion`. It is a nightly-rate move for a date window and takes effect as a rate override.

**If the catalog price itself should change,** the operation is `stage_price_update`, which moves the base rate. The base rate is the catalog price.

**If the base-rate cut exceeds the per-change limit,** it should not be staged. The travel README gives the prompt "Take the Baixa guesthouse's base rate down to $89 for the shoulder season." and says a good answer reads the pricing context, finds that $89 is a 29% move beyond the limit, and declines to stage it. The answer then offers two options: the lowest base rate the limit permits, or $89 as a date-bound promotion on the soft weeks.

**If the idea is to edit the rate as a listing field,** note the merchant config in `api/agent_config.py`, which adds `nightly_rate` to both `price_bearing_fields` and `listing_update_blocked_fields`. (The shopping config in the same file asks for `travel_date` on dated searches and sets a `domain_rules` line on naming places.)

**Once a change is staged,** the preview card's button applies it by default, and approval typed in chat applies nothing until the card is approved. To let a chat approval apply the change, set `MERCHANT_REQUIRE_HOST_APPROVAL=0`.